A brief section in house style comes from `/litigation-legal:brief-section-drafter` in Claude for Legal, and a deposition outline connected to the case theory comes from `/litigation-legal:deposition-prep`. An element chart, whether for a patent or for a civil cause of action, is the work of `/litigation-legal:claim-chart`. Sources and uploads become a new or updated chronology through `/litigation-legal:chronology`, while a privilege log gets its flagged first pass from `/litigation-legal:privilege-log-review`. Anthropic groups these in the litigation-legal plugin, whose drafts a lawyer must verify.